**`total_tokens` in Get Token Usage By Dimension**

`total_tokens` is the token count across all token types for a row of Get Token Usage By Dimension, the beta Claude API endpoint `GET /v1/organizations/analytics/usage`. It is also the value that the default `order_by` sorts on. Anthropic's example row reports a `total_tokens` of 5,375,500, made up of 1,284,500 uncached input tokens, 3,200,000 cache-read tokens, 0 cache-creation tokens and 891,000 output tokens.